**Q: I'm new to this. Our company works in a niche field with its own jargon, and I figured the only way to make Claude useful there is to retrain it. Is that right?**

Retraining is not the only route. The evaluation set of the Claude Cookbook "Retrieval augmented generation" guide (July 2, 2024, written for Claude 3-era models) names this as a key advantage of prompt engineering, the practice of shaping results through what you write in the prompt: a model can be adapted by giving it domain-specific context in prompts, with no retraining. For your case, that means putting your field's terms and background material into the prompt. Retrieval augmented generation (RAG), the guide's subject, lets Claude draw on internal knowledge bases to answer domain-specific questions.